**NetworkPolicy and the dispatcher's port**

A Kubernetes NetworkPolicy selects whole pods, which matters for self-hosted Claude Managed Agents sandboxes. Since the pod's `fetch` container (which collects the work secret) can reach the port of `cma-dispatcher`, so can a command that the agent runs in the same pod's `worker` container. Reaching the port is not enough to obtain a work secret, the credential that embeds a short-lived session token. The dispatcher gives one only to a request that carries the service-account token or the sandbox's nonce, and `worker` holds neither.